**Self-test: five scenarios involving Claude for Foundation Models**

Claude for Foundation Models is a beta Swift package that lets Apple's Foundation Models framework, in the OS 27 betas, use Claude. Work out each answer before reading it.

**1.** A recipe app sends a prompt to Claude through the package. Who handles the request, and who pays?

The request passes directly from the app to the Claude API. Apple has no place in that path and sees neither prompt nor response. The developer's Anthropic account is billed at standard API pricing, so the organization needs an available credit balance or an active billing method.

**2.** A teammate writing a service in another language wants direct Messages API access. Is this package the tool?

No. That job belongs to the Client SDKs. The package is not a general-purpose Messages API client: it offers the Foundation Models provider conformance plus types that configure it and report on it, such as `ClaudeLanguageModel`, `ClaudeModel`, `AuthMode`, `ClaudeServerTool` and `ClaudeServerToolActivity`.

**3.** Which API model ID does `.opus5` refer to?

It refers to `claude-opus-5`. `ClaudeModel` constants mirror API IDs and also carry the model's capabilities.

**4.** One screen should use Claude and another Apple's on-device model. Does that take two sets of calls?

No. Both screens use `LanguageModelSession`, where `respond(to:)`, streaming, guided generation and tool calling work alike, and the app passes each session the model it wants.

**5.** How can someone watch Claude stream a reply with web search before writing any code?

On a macOS 27 host, they can run `Examples/ClaudeExample` from the `anthropics/ClaudeForFoundationModels` repository. This complete command-line target streams a chat turn to the terminal, and adding `--search` enables server-side web search for the turn.